**Plugin from a claude.ai-hosted marketplace. Which version does Claude Code use, the manifest's?**

Not the manifest's. When a plugin comes from a marketplace hosted on claude.ai, its version is the one claude.ai records for it, and Claude Code doesn't read the `version` field in the plugin's manifest. This differs from most plugins in marketplaces you add by source, where the manifest's `version` is checked first. The version matters because Claude Code uses it to detect updates and to name the plugin's cache directory, so for these plugins the claude.ai record is the value to look at.